Extending the TypeScript MCP server for Claude Managed Agents (anthropics/claude-quickstarts) with a new tool takes two steps, as its CLAUDE.md describes. A tool needs an SDK call, a zod schema, and a scope chosen from `"agent"`, `"session"` or `"listing"`. The schema and scope are supplied at registration, which happens in `src/tools.ts`, after the SDK call itself has been written in `src/managed-agents.ts`.